# `PostToolUse` on the `Agent` tool in Claude Code

A `PostToolUse` hook on the `Agent` tool, the tool Claude uses to spawn subagents, is the way to add context to the parent session after a foreground subagent returns. `SubagentStop` serves a different recipient: the `reason` or `additionalContext` text that it returns goes to the subagent and keeps the subagent running.

```json
{
  "hooks": {
    "PostToolUse": [
      {
        "matcher": "Agent",
        "hooks": [
          { "type": "command", "command": "/path/to/script.sh" }
        ]
      }
    ]
  }
}
```